Sofia captions town council meetings held on Zoom. Her server gets notified when live media starts, does its connection setup, and only then replies to Zoom. Lately she sees the same meeting being connected twice.

The order of her steps is the likely cause. The zoom-rtms skill in the partner-built Zoom plugin (anthropics/knowledge-work-plugins on GitHub) warns that a webhook handler for Zoom Realtime Media Streams (RTMS) must respond with HTTP 200 immediately. If the response is delayed, Zoom retries, and the retries create duplicate connections. Its example replies first and connects afterwards:

```javascript
app.post('/webhook', (req, res) => {
  res.status(200).send();  // CRITICAL: Respond immediately!

  const { event, payload } = req.body;
  if (RTMS_EVENTS.includes(event)) {
    connectToRTMS(payload);
  }
});
```

`RTMS_EVENTS` holds the start events, such as `meeting.rtms_started`, and `connectToRTMS` opens the signaling WebSocket. Duplicates matter because RTMS allows only one connection and new ones kick out existing ones.